**`web_fetch` refuses a link that I know is valid. Self-hosted Claude Managed Agents, freshly upgraded to 0.20.0. Firewall problem?**

Check where the agent got the link first. Release 0.20.0 restricted `web_fetch` so that it fetches only URLs that come from certain sources, and some fetches that succeeded in 0.18.0 were refused after that change. A working URL can therefore be turned down because of its origin.

The system prompt is one example of a place outside the accepted sources. When a URL comes from somewhere like that, send it to the agent in a user message instead.